**How do I work out how many tokens context editing saves from a `count_tokens` result?**

Subtract one field from the other. When you call the Claude API token counting endpoint with `context_management` (context editing beta, header `context-management-2025-06-27`), the response carries two numbers. `context_management.original_input_tokens` is the count before any clearing, and the top-level `input_tokens` is the final count after context editing.

```json
{
  "input_tokens": 25000,
  "context_management": {
    "original_input_tokens": 70000
  }
}
```

In the Python SDK, with `response` returned by `client.beta.messages.count_tokens`:

```python
saved = response.context_management.original_input_tokens - response.input_tokens
```

For the output above, a 70,000-token prompt shrinks to 25,000 tokens, which is a saving of 45,000.